# The Zoom Plugin's CoBrowse Troubleshooting Guide

The Zoom plugin is a partner-built Claude plugin for planning, building, and debugging Zoom integrations, kept in the anthropics/knowledge-work-plugins repository on GitHub. Among its skills is cobrowse-sdk, which contains a troubleshooting file titled "Common Issues". That file opens with quick diagnostics for Zoom CoBrowse SDK problems and continues with entries that pair a symptom with a fix.

## The four quick diagnostics

1. Ensure that the SDK script or package is loaded.
2. Verify role-specific JWT (JSON Web Token) generation on the server.
3. Validate token expiry and clock skew, the difference between the clocks of two systems.
4. Confirm the session PIN flow between customer and agent.

## Loading the SDK without a build pipeline

The first diagnostic is closely related to an entry on plain HTML and Express pages. Quickstarts for the SDK assume Vite or another modern build pipeline, so an adaptation to plain HTML/Express can break. Two corrections are given. The SDK should be loaded exactly as the official snippet expects, because script order matters. Bundler-only patterns, such as ESM imports and `import.meta`, should be kept out of plain HTML unless a bundler is added to the project.

## Finding documentation that still works

Links to the official documentation may turn out to be stale or may return 404. For that case the guide points developers to the curated references under `references/`, which are meant to stay stable even if external URLs drift. A developer who needs working code is told to begin with the official sample repos referenced by the cobrowse-sdk skill and then adapt them to their own stack.